Before letting one of his engineers take part in an industry discussion about the Model Context Protocol (MCP) in finance, an engineering manager at a brokerage wants to know how many hours it will cost. His team is small, and a weekly two-hour commitment would be a hard sell.

The group in question, the MCP Financial Services Interest Group (FSIG), initially meets monthly, for up to 60 minutes. That puts the starting meeting load at no more than one hour a month. The schedule is not fixed forever: the group's Facilitators, who lead FSIG, may revisit the cadence if recurring topics, sustained interest or the volume of proposed agenda items warrant meeting more often. The manager can budget for one short meeting a month now and keep in mind that the frequency could rise.